An HTTP 403 response to a request that tries to turn off a Claude API key can be told apart by reading `error.details.error_code` in the body. The value may be `api_key_requester_unconfirmed` or `sandbox_egress_restricted`, since both share that status. Error handling should cover the API's general HTTP errors as well, because they remain possible. These two codes are the ones defined for Disable API Key, a beta organization endpoint.